Hooks are a Claude Code customization feature that runs shell commands before or after actions that Claude Code takes. One example of an "after" hook is auto-formatting that runs following every file edit. A "before" example is running lint ahead of a commit. In each case, you supply the shell command and tie it to the Claude Code action.